A finance analyst is building next year's cloud budget. Her company will hold the stored prompts and responses for Anthropic's no-retention option, and she needs to know which services are allowed and who sends the storage bill.

Zero data retention with Enterprise Frontier Safeguards (EFS ZDR) offers two arrangements: the customer manages the storage, or the company building on Claude does. The party that manages it is the storage owner. With either option, the storage owner can use Amazon S3 or Google Cloud Storage in its own account.

The storage owner's cloud provider bills for it as usual. The charges cover storage, reads, writes, key operations, and any network transfer, so those are the five lines for the analyst's budget. Because her company is the storage owner, the storage sits in her company's account and its cloud provider bills those charges.